**Our token budget is fine and we're nowhere near the context limit. Would context editing still do anything for us?**

It can. Context editing, a beta feature of the Claude API, selectively clears specific content from the conversation history as that history grows. Lower costs and staying within limits are two of its benefits, but it is also a way to curate what Claude receives. Context is a finite resource with diminishing returns, and irrelevant content degrades the model's focus. A pile of stale search results from twenty steps ago competes for attention even when it fits in the window. Context editing gives you fine-grained runtime control over that curation. You enable it with the beta header `context-management-2025-06-27`.